**Letting Claude see the text that was cut off**

When a turn stops partway through a block and no token can resume it, a follow-up `user` message won't show that block to the model. This holds for each model that supports resumption, `claude-sonnet-5-6` for example. The remedy is to copy the unfinished text into a `text` block at the end of the `assistant` message. Do this while preparing the turn, then add the `user` message after the complete blocks. Resumable Messages, in beta on Claude Platform, names this route Ask Claude to continue.